**Design note: pairing OpenTelemetry with Compliance API transcripts for Cowork and Claude Code**

*Context.* An engineering team on Claude Enterprise wants a live dashboard of Cowork and Claude Code activity, and it also wants to read past sessions. Two mechanisms overlap here. OpenTelemetry (OTEL) logging streams per-event telemetry, as activity occurs, to infrastructure that the team runs. The Compliance API works after the fact and retrieves per-session transcripts that Anthropic has retained.

*Decision.* OTEL feeds the dashboard, since it delivers events as they happen. The Compliance API supplies session content. OTEL is able to capture prompts and responses too, but Anthropic recommends the Compliance API for retrieving the content of Cowork and Claude Code sessions.

*Joining the data.* Organization and user identifiers are shared between OTEL events and Compliance API records, so the team's warehouse can join the two on those values.

*Metadata available from the Compliance API side:*

- Local sessions, which run on users' machines, expose owner (`user.id` and email address), organization, workspace, `product_surface`, `created_at`, and `updated_at` through the list and retrieve endpoints. They have no `status`.
- Remote sessions, which run in the cloud, expose owner, organization, status, timestamps, `product_surface`, and `scheduled_task_id` through the list endpoint.

The warehouse schema should therefore allow an empty status column for local rows.

*Known gap.* Spending cannot be computed from transcripts. Local and remote transcripts both leave out token usage, cost, and latency, and they leave out thinking blocks as well. A cost panel would draw on a third system, the Claude Enterprise Analytics API, which provides token usage and cost.